**We're on Enterprise and block some sensitivity labels in the Microsoft 365 connector. I expected a log entry each time Claude gets refused a labeled file, but I see none. Misconfigured?**

That's expected behavior. Content refused by label blocking isn't recorded as a separate event in Claude's audit logs. For Enterprise organizations, the organization's audit logs do capture the configuration changes around the feature: connecting a Microsoft Entra tenant, disconnecting one, and changing which labels are blocked. You can therefore trace changes to the blocked labels and to the tenant connection, but you won't find individual refusals listed as their own events in Claude's logs.